**`inferenceFoundryClientId` and the Claude Office add-in**

`inferenceFoundryClientId` identifies the Entra app registration that Claude Desktop's in-app Foundry sign-in uses, and keyless Foundry sign-in for Claude for Microsoft 365 uses that same registration. To prepare it for the Office add-in, the admin adds the Azure Cognitive Services delegated permission `user_impersonation`, grants admin consent, and registers the add-in's redirect URI. Keyless sign-in means each user authenticates to Microsoft Foundry with their own Entra ID token.